The OIDC JSON Web Token (JWT) that a self-managed Kubernetes cluster signs for a pod is the credential behind Claude API Workload Identity Federation (WIF) on Kubernetes. The cluster delivers it to the pod as a projected service account token, and this works for every pod. Distributions such as kubeadm, k3s, OpenShift and on-premise installations all sign these tokens. With WIF configured for the cluster, the pod presents its JWT and authenticates to the Claude API with it.